"Immediate Risks" is the first part of the Known Potential Risks subsection in protocols drafted with the clinical-trial-protocol skill from Anthropic's anthropics/healthcare repository. Claude is told to list 5-10 specific risks that occur during or shortly after the intervention. Drug protocols give common adverse events by frequency and severity with citations, serious adverse events, and organ toxicities with grades. Device protocols give procedural risks such as infection rates and bleeding, device malfunction rates and immediate complications. Risks from study procedures, such as blood draws, imaging contrast and biopsies, are listed as well.